**Authenticating and labeling a federation issuer request**

A credential, a body format and an API version are each stated in a header of Anthropic's example request for adding a trusted OIDC issuer. The credential, an `org:admin` OAuth access token rather than an Admin API key, travels in `Authorization: Bearer`. The JSON body is declared with `Content-Type: application/json`, and the version is given as `anthropic-version: 2026-10-21`, an optional header. The request that carries all three is the Claude API's Create Federation Issuer call for workload identity federation, `POST /v1/organizations/federation_issuers`.